**Do I need a second `Anthropic::Client` just so that one Ruby request gets a 5-second limit?**

No. The Anthropic Ruby SDK accepts a per-call timeout, in seconds, under `request_options`:

```ruby
anthropic = Anthropic::Client.new
anthropic.messages.create(
  max_tokens: 1024,
  messages: [{role: "user", content: "Hello, Claude"}],
  model: :"claude-opus-5-6",
  request_options: {timeout: 5}
)
```

The error raised on timeout is `Anthropic::Errors::APITimeoutError`. Keep in mind that the SDK retries timed-out requests by default, up to two times, so your code may not see that error after the first attempt. Adding `max_retries: 0` to the same `request_options` hash turns retries off for this call.